**Q: Our developers log in to the Claude apps gateway with their work accounts. Who gets to see their email and group membership after that?**

Identity data (email, groups, and `sub`, the identity provider's subject identifier) flows from your identity provider (IdP) through the Claude apps gateway to the Claude Code CLI. The CLI then stamps it on its OTLP telemetry exports, which go through the gateway to your collector. The gateway never sends this identity data to Anthropic. One option adds a recipient: if you turn on `forward_user_identity`, the gateway also sends the developer's email and IdP subject as headers to your proxy.